The `event` field of an `inference_hooks_request_denied` activity in the Claude Compliance API (`GET /v1/compliance/activities`) names the hook event that the organization's Inference hooks endpoint denied. It matches the value that the endpoint received as `type`. `"prompt"` is the request's prompt, inspected before the model ran. `"tool_call"` is the tool calls in a model response, inspected before any of them ran. `"file"` is an uploaded file, inspected before it was stored. When `event` is absent, it means `"prompt"`.